`npx office-addin-manifest validate` is the check that the claude-for-msft-365-install setup wizard runs on the Claude Office add-in manifest right after generating it. The Microsoft 365 Admin Center validates the manifest again when an admin uploads it. If the upload errors, the wizard says this command should have caught the problem in the manifest-generation step and that it should be re-run, once per manifest file (Outlook has a separate manifest):

```bash
npx -y office-addin-manifest validate manifest.xml
npx -y office-addin-manifest validate manifest-outlook.xml
```